**An unchanged timestamp is no reason to skip a transcript**

Skipping a repeated session because its `updated_at` matches the stored copy is a mistake in a Claude Compliance API activity poll (`order_by=updated_at`) of Claude Enterprise remote sessions. Refetch the transcript regardless. Repeats are normal: runs overlap, and a session that is active during one run can be listed more than once in it. Hold the parameters constant across pages and stop only at a `null` `next_page`. To merge the results, retain each session's most recent entry and match both sessions and messages on `id`.